Priya reviews pull requests for a front-end team and keeps finding leftover debug logging, calls that evaluate strings as code, and direct HTML assignment. She would also like a signal when Claude Code touches environment files, Git internals or installed dependencies.

Hookify, a plugin in Anthropic's claude-plugins-official repository, covers edits through rules with `event: file`, which match the Edit, Write and MultiEdit tools. Its `/hookify` command file suggests two kinds of file patterns. To match code, it offers `console\.log\(|eval\(|innerHTML\s*=`. To match file paths, it offers `\.env$|\.git/|node_modules/`.

The code rule for Priya's project could read:

```markdown
---
name: warn-console-log
enabled: true
event: file
pattern: console\.log\(|eval\(|innerHTML\s*=
action: warn
---

This edit adds console.log, eval or an innerHTML assignment.
```

For the paths, the multi-condition rule format accepts a condition with `field: file_path`, `operator: regex_match` and a path pattern.